**Q: I'm new to Zoom's Windows Meeting SDK. Can my app just join a meeting first and sort out credentials afterwards?**

No. The Windows authentication guide in the Zoom plugin for Claude (part of Anthropic's knowledge-work-plugins repository) states that "Authentication is the first required step before joining meetings." For Meeting SDK apps, the SDK uses JWT authentication, where JWT stands for JSON Web Token. In practice your app passes the token to the SDK's `SDKAuth` call and waits for the `onAuthenticationReturn` callback. In the guide's sequence, creating the meeting service and joining or starting a meeting both come after that callback, so the JWT has to be ready before any meeting work begins.